**Some of our Claude Code sessions never turn up in the Compliance API session endpoints. Half the team goes through Amazon Bedrock, a few use Console keys, and others run it in the cloud. Is something broken?**

Probably not, since each of those setups is a known coverage gap. The Compliance API does not capture these Claude Code sessions:

- Sessions authenticated with a Claude Console Developer API key.
- Sessions run through a third-party cloud platform: Amazon Bedrock, Google Cloud, or Microsoft Foundry.
- Claude Code cloud sessions, which run on cloud infrastructure instead of the user's machine. This group includes Claude Code cloud scheduled tasks, formerly called routines.

The last group has an exception. A cloud session can be returned if it belongs to a project in the new projects experience, where session coverage is in beta.